Priya manages developer tooling at a logistics firm. The morning after she edits the company's Claude Code policy, engineers report that the MCP servers they added themselves are no longer admitted, while the company-supplied ones work fine.

That pattern points to `allowedMcpServers` in Claude Code's managed settings, the policy an organization deploys to every developer's machine. When this key is present but invalid, Claude Code enforces it as an empty allowlist until the value is fixed, so no user-added MCP server gets in. Servers delivered through `managedMcpServers` still load, and servers in `managed-mcp.json` load according to the rules for servers that skip the allowlist check.

Had only one entry been invalid, Claude Code would have stripped it and enforced the valid subset. Priya runs `claude doctor` on an affected machine, which lists each invalid entry with its source and field, then corrects the value and redeploys.